**From copying answers to getting work done**

Beatriz maintains a small nonprofit's website. With a chat assistant, she describes a bug, copies the suggested fix into her editor, runs the build, and pastes the error back. She wants the assistant to do those steps itself.

Claude Code can, because it gives Claude tools. A tool is an action Claude can take, such as reading a file, editing code, running a shell command, searching the web, or spawning a subagent (an assistant that handles a delegated task). Tools are what make Claude Code agentic; without them, Claude can only respond with text.

Beatriz describes the bug once. Each tool use returns a result that informs Claude's next decision in the agentic loop, the cycle of gathering context, acting, verifying, and repeating. A build error therefore goes straight to Claude and shapes its next edit.